Cash & Finance is the ledger portion of the report produced by the business-pulse skill in Anthropic's Small Business plugin. It draws on whichever accounting ledger the business has connected. Five ledgers are supported as peers: MYOB, NetSuite, QuickBooks, Xero and Zoho Books. In the skill's `data_sources.md`, the QuickBooks table comes first only because it is the longest, and the other tables map the same metrics. Amounts carry the business's currency code, and thresholds are expressed in that same currency.